**Network reach and FIPS for the gateway's role assumption**

Network rules around a Claude apps gateway have to let it reach `sts.<region>.amazonaws.com` if any Amazon Bedrock upstream assumes an IAM role through `assume_role`, a feature of Claude Code v2.1.281 or later. That regional host is where the gateway gets its role credentials. Switching these STS calls to the FIPS endpoint is not done with `use_fips_endpoint` in an AWS config file. It is done in the gateway's environment, with `AWS_USE_FIPS_ENDPOINT=true`.